A user asks Claude for a draft, then for changes in two later turns, and Claude revises the same document each time. That document is an artifact, and the Claude Compliance API (Claude Enterprise only) keeps its revisions distinct in the Get chat messages response. Storing `artifacts` entries keyed on `id` alone would merge them, because all revisions share that value. The field that is new with every revision is `version_id`, with values such as `claude_artifact_version_01KmNpQrSt3UvWxYz5AbCdEfG`.